**Compacted or not, two edits were refused**

Growing the `tools` list by one entry or rephrasing the system prompt drew a 400 error from the Claude API whether or not the conversation had been compacted, in a test that Anthropic ran on November 9, 2026. Claude Opus 5.5 and Claude Fable 5.2 used adaptive thinking, `high` effort, and no caching. In the compacted case, the request sent back a reply containing a compaction block and then a thinking block. Every one of these requests had `prefix_mismatch_behavior` set to `"error"`.